At least 30 pages and at least 10,000 words are the floors for the equity research report, whose target ranges run up to 50 pages and 15,000 words. Between 25 and 35 charts are embedded as images, alongside 12 to 20 comprehensive tables, and the file format is .docx. These numbers specify the deliverable of Task 5, Report Assembly, in the initiating-coverage skill of Anthropic's equity-research plugin.